**How do I get access to self-hosted Claude Managed Agents?**

We want agents working on our Git repositories through our own server. Who do we ask?

**Answer:** Contact your Anthropic account team. That team handles requests for access to self-hosted Claude Managed Agents. It's also worth checking whether you belong to a Claude Console organization that already has access. If you do, sign in to the Claude Console at https://platform.claude.com and switch to that organization. If none of your organizations has access, the request to your Anthropic account team is the step to take.